**The 200-search session limit in Claude Code**

Runaway search loops were the problem that Claude Code 2.1.212 addressed on July 17, 2026 by capping how many times the WebSearch tool could be called. The cap was session-wide, counting calls over the entire session, and it defaulted to 200. Users who needed a different number could tune it with `CLAUDE_CODE_MAX_WEB_SEARCHES_PER_SESSION`.